An IT administrator named Grace runs a remote MCP server that connects Claude Code to the company's ticket tracker. So far she has emailed setup steps to each new developer, and about half never finish them. She wants everyone to have the server without losing the servers they set up on their own.

Claude Code's `managedMcpServers` setting fits. It provides remote MCP servers to every user, alongside the MCP servers those users add themselves. The tracker server arrives from the organization, and each developer's own additions sit next to it.

The key works only in managed settings, the settings an organization deploys. It does not belong in `~/.claude/settings.json`, `.claude/settings.json`, or `.claude/settings.local.json`. Grace lists the remote tracker server under `managedMcpServers` in the managed settings she deploys and retires the setup email.